# Capacity worksheet: cataloging 1,000 museum object photos with Claude

Fill in these lines before choosing a model and a batch size for Claude API requests.

**Line 1: tokens per photo.** Claude models divide an image into 28×28-pixel patches called visual tokens. Divide width and height by 28, round each result up, and multiply: `⌈width / 28⌉ × ⌈height / 28⌉`. Reference values that neither resolution tier resizes are 64 tokens at 200x200 px, 1,296 at 1000x1000 px and 1,521 at 1092x1092 px.

**Line 2: image input cost.** Tokens times the model's input-token price.

| 1,000 photos at | Model and price per million input tokens | Estimate |
| --- | --- | --- |
| 1000x1000 px | Claude Haiku 4.5, $1 USD | about $1.30 USD |
| 1000x1000 px | Claude Opus 5.6, $4 USD | about $5.18 USD |
| 3840x2160 px | Claude Opus 5.6, $4 USD | about $19.14 USD |

**Line 3: fidelity needed?** A high-resolution model (Claude 4.7 and later) can spend up to about triple the tokens that a standard-tier model spends on one image. That detail helps with dense documents, screenshot understanding and computer use. For a short description of a vase, downsample first; resizing before upload also helps latency.

**Line 4: minimum number of requests.** A model with a 200k-token context window takes 100 images per request, giving at least ten calls. Other models take 600, giving at least two. The claude.ai app, at 20 images per message and 10 MB each, would need 50 messages.

**Line 5: payload check.** The first-party Claude API caps a request at 128 MB, and other platforms set their own caps, so size can bind before count. Files API uploads referenced by `file_id` keep requests light, yet many large photos can still fail below 600 unless they are reduced before upload.